`engine.create` is the step in which Claude Code's built-in `telemetry` mod builds its sender, over the result of `await next(e)`, and then passes up an object combining its own `telemetry` noun with what lies beneath:

```js
{ ...{ telemetry }, ...beneath }
```

The order of the spread matters. Since `beneath` comes last, a `telemetry` that the engine already has keeps its place, and the mod's version is added only where none exists. Nothing beneath is replaced by this step.